**`client.messages.create` in the Claude Cookbook web page summarizer**

`client.messages.create` is the Anthropic Python library call that generates the summary in the Claude Cookbook recipe "Summarizing web page content with Claude Haiku." The recipe gives it three arguments: `model`, set to the constant `MODEL_NAME` (`"claude-haiku-5-5"`); `max_tokens`, set to 2048; and `messages`, a list holding one user message with the fetched page and the instruction to summarize it.

```python
response = client.messages.create(model=MODEL_NAME, max_tokens=2048, messages=messages)
```

The `client` object is created earlier with `client = Anthropic()`, and the summary is read from the text blocks in `response.content`.